**Wording a prompt that asks Claude to locate something**

A request such as "Give the bounding box of the search field in pixels, measured from the top left" suits the Claude API better than one asking for values between 0 and 1000. Scaled values of that kind are handled poorly by Claude, with no exception made for Claude 4.7 and later models or for others. Converting to a relative scale is simple arithmetic that belongs in application code after the response arrives. What the prompt should name explicitly is absolute pixel coordinates.